**Worked Example: A Git Push from Claude Code on the Web**

Claude Code on the web is one of two sandboxing-based features that Anthropic introduced on October 8, 2025 in "Beyond permission prompts: making Claude Code more secure and autonomous"; the other is a sandboxed bash tool, which users were told to start by running `claude --sandbox`. Both aim at a more secure workspace and more autonomy with fewer permission prompts. This example follows one push from a web session.

1. **The session starts.** A developer goes to claude.com/code, the address Anthropic gave for trying the feature. The session executes in its own isolated sandbox in the cloud, where Claude Code has full access to its server.
2. **The work is ready to push.** Anthropic designed the sandbox so that sensitive credentials, such as git credentials or signing keys, never enter it.
3. **The git client authenticates.** All git interactions pass transparently through a custom proxy service. From inside the sandbox, the git client presents a custom-built scoped credential to that service.
4. **The proxy checks the request.** It verifies the credential and also the contents of the interaction, for example ensuring that the push goes only to the configured branch.
5. **The request goes out.** The proxy attaches the right authentication token and then sends the request to GitHub.

Suppose the code running in the sandbox had been compromised before step 3. According to Anthropic, the user is still kept safe from further harm, because the sensitive credentials were never inside the sandbox with Claude Code.